Less bias, more consistency and sharper post-interview debriefs are the benefits that Anthropic's small-business plugin attributes to a well-made interview guide. The stated reason debriefs improve is that "everyone evaluated the same things the same way." Instructions for building such a guide, along with its scoring rubric, are in the file `small-business/skills/job-post-builder/reference/interview-guide-structure.md`, part of the job-post-builder skill in the anthropics/knowledge-work-plugins repository on GitHub.